**Most of our reviewers are on Windows laptops. Any gotchas before I script the step that saves their Safety Case findings?**

Watch out for Windows PowerShell 5.1. It adds a byte order mark to the file, and a Safety Case response file in Enterprise Frontier Safeguards (beta) must be plain JSON without one. A file with that mark is invalid, so Anthropic handles the case as if you hadn't responded.

The failure is easy to miss because Anthropic doesn't tell you that a file is invalid. If no valid response is written within 7 calendar days of the case's `created_at`, the closing reason is `window_ended`. Have your script confirm that the output has no byte order mark before it writes `review-responses/<case_id>.json`. A bad file that's already uploaded can be replaced while the case is open.